An unindexed event that was absent from all your earlier reads breaks a verification rule if your organization is still enrolled in Access Transparency, since new events on the Activity Feed may not show up without a position in the transparency log (beta, Compliance API). Note which events have no index the first time your verifier runs, so that you can tell them apart from later arrivals. That first-run group is known as pre-log history.